**Q: How can I tell how current Anthropic's analytics usage data is? My dashboard's most recent hours look low, and one query returned nothing at all.**

Check the top-level `data_refreshed_at` field in the response from `GET /v1/organizations/analytics/usage` (beta, Claude API). It is the RFC 3339 timestamp of the export that the response was served from, and it acts as a watermark: data beyond that moment is incomplete, which explains low recent hours. For stable results, set the `ending_at` parameter to that value or earlier.

For the empty result, see whether `data_refreshed_at` was null. It is null when no export yet covers any part of the requested range, and `data` is empty in that case. Values before the watermark can still be revised until about 7 days after the end of the usage's calendar month.